**Answering "where does my code go?"**

During a rollout, developers and security reviewers commonly ask where their code ends up. The short answer has two parts. First, the agent executes locally and sends context straight to Anthropic's API for inference, with no third-party servers involved. Second, on the Enterprise plan, the prompts and code a customer submits are not used by Anthropic for model training. Both points describe Claude Code, Anthropic's AI coding agent.